**A session that outlasts its date stamp**

When a long Claude API session runs past midnight, the date written at the start is stale. Regenerating `system` or the first message to fix it can invalidate earlier thinking on Claude models with preserved thinking. Report the new value in the outgoing user message instead, following any tool results, and keep it in the history afterward. Repeat this only at the next change. The value gets a text block to itself:

```json
{
  "role": "user",
  "content": [
    { "type": "text", "text": "Environment update: today is now Tuesday." },
    { "type": "text", "text": "Continue with the migration." }
  ]
}
```